**Starting a JavaScript-orchestrated workflow from Python**

A Python developer who wants to trigger a Claude Code dynamic workflow does not have to write JavaScript or install the CLI separately. Claude writes the orchestration script that coordinates the subagents, and the runtime that executes it is part of Claude Code. The Python package that drives this runtime also ships with the Claude Code CLI inside it. That package is the Claude Agent SDK (`claude-agent-sdk`); versions 0.2.90 and later carry a CLI that meets the v2.1.154 minimum for workflows.